**Same-namespace MCP servers and the Helm egress default**

MCP servers that run as pods in the release's namespace are allowed by a default rule when the egress policy of the Claude Enterprise MCP tunnel Helm chart is enabled. That rule stops applying once the chart's server list gets any entry. Routing OAuth sign-in through the tunnel with this policy on requires an entry for the authorization server, so a previously empty list should gain your remaining servers at the same time. The list is the top-level value `networkPolicy.egress.mcpServers`.